**Noticing that a skill's or command's frontmatter failed to load**

A skill or command with unreadable frontmatter (the metadata at the start of its file) used to appear in Claude Code with nothing but its first heading. On January 5, 2027, Claude Code 2.1.359 added an explicit statement that the frontmatter couldn't be read. An author checking a skill or command can find that statement in two places: `/help` and the `/` menu.